Using a self-hosted sandbox with Managed Agents (CMA) became supported in Anthropic's command-line tool on 2026-05-19. Sandbox helpers were included as part of that client addition. In the history of the anthropics/anthropic-cli repository, the change is recorded as version 1.9.0 of the `ant` CLI, between 1.8.0 (2026-05-13) and 1.10.0 (2026-05-28).